**Choosing a scope for `modernize-review`**

`modernize-review` is a command of the code-modernization plugin for Claude Code (GitHub repository anthropics/claude-plugins-official). It asks a person to confirm or correct the judgement-dependent rules in `analysis/$system/BUSINESS_RULES.md` and records the answers so the plan and the build honor them. It takes `<system> [flagged|p0|all]`, and the second argument, the scope, decides which rules come up.

The scope works from what is on each rule card. Every card has a `### RULE-NNN` heading, a Priority (such as P0) and a Confidence, and some have a suspected defect or an SME question, which is a question for a subject-matter expert.

- **Choose `flagged`, or give no scope,** to see the doubtful P0 rules. This default covers P0 rules that have a suspected defect, an SME question or less than High confidence. It also adds any rule that the brief's open questions name.
- **Choose `p0`** to go through every P0 rule, including those with High confidence and nothing flagged.
- **Choose `all`** to go through every rule, whatever its priority.

Whichever scope is chosen, it applies only to undecided rules. Rules already answered in `analysis/$system/RULE_REVIEWS.json` are skipped, and the command says how many.

Time can guide the choice. Before asking, the command tells Claude to state how many rules will be asked, at about a minute per ten rules, so thirty rules come to roughly three minutes. If the scope leaves no rule to ask about, Claude is told to say so and give the next command.